MCP helpers are absent from the Anthropic Rust SDK for the Claude API, the beta `anthropic` crate. A Rust program that wants Claude to work with the tools of an MCP server has two substitutes. One is the MCP connector. The other is to take the tools that the server offers and declare them as your own tools in the request. Since the Rust SDK also lacks a tool runner, tools declared that way are handled in a manual tool-use loop.